Claude Approvals (beta) and Code Review (research preview) both act on GitHub pull requests, and the model calls of both bypass Inference hooks, the Claude Enterprise feature that sends governed requests to an organization's AI security server. For Claude Approvals, the pull request content, classifier prompts and tool calls aren't sent to the endpoint, including in runs of custom classifiers that repositories define. Local reviews are treated differently: a review that a user runs in Claude Code with `/code-review` is governed.